**When `requestState` is omitted in MCP SEP-2322**

`requestState` is the optional string that a Model Context Protocol server passes through the client to keep context between retries. In the Azure DevOps example of SEP-2322 (Multi Round-Trip Requests, created 2026-02-03, Final status), the server's first `input_required` response leaves it out. The client re-sends the original tool arguments on retry, and nothing else has been gathered yet, so there is no state to carry. The retry adds only `inputResponses`, the user's answers.

```json
"params": {
  "name": "update_work_item",
  "arguments": {
    "workItemId": 4522,
    "fields": { "System.State": "Resolved" }
  },
  "inputResponses": {
    "resolution": { "action": "accept", "content": { "resolution": "Duplicate" } }
  }
}
```